Fabrication risk is higher for citations with a `verify` tag, such as `[web search — verify]`, so those are the first to check; that tag and others like `[Westlaw]` record a cite's origin. Every authority in the outline needs checking, because an AI model generated the case law and the rule citations, including FRCP 30, state equivalents, local rules and standing orders. Currency and scope should be confirmed on Westlaw, CourtListener or the user's research platform before the deposition. Anthropic's `/deposition-prep` skill, in the claude-for-legal repository's litigation-legal plugin, closes its outline with this cite-check notice.